The advisor tool, in beta on the Claude API, pairs an executor model with an advisor model that must be at least as capable. A Claude Fable 5.2 executor accepts just two advisors: Claude Fable 5.2 and Claude Mythos 5.2. Any other choice, including Claude Fable 5.1 or Claude Mythos 5.1, returns a 400 `invalid_request_error`. This is a breaking change from Claude Fable 5.1, so set `model` in the advisor tool definition to `claude-fable-5-2` or `claude-mythos-5-2` when you move the executor.